**Design note: a Claude Code mod that registers a tool, calls a model and screens agents**

A mod is plugin code that hooks Claude Code events and calls `$` functions such as `$.tool.register`. This note records four decisions and the release each one depends on.

**Tool visibility.** Our tool is needed on nearly every turn, so its schema should sit in the prompt from the start. Claude Code 2.1.293 (October 7, 2026) added `isDeferred` to `$.tool.register` for this purpose. We pass `isDeferred: false`, which lists the schema up front instead of leaving it behind tool search.

**Model calls.** The mod sends the same long instructions with each call. Version 2.1.292 (October 6, 2026) brought prompt caching to `$.model.complete`: both `prompt` and `system` accept blocks of text, and `cache: true` on a block caches the request up to that block. The fixed instructions therefore go first, with the flag on their last block, and the changing input follows.

**Events.** Two additions in 2.1.292 apply. We hook `prompt.autocomplete` to put our own rows into the prompt box's autocomplete list. We also hook `agent.spawn`, which that release extended to workflow agents, reported with their run and index, so the mod is able to refuse them.

**Tests.** Version 2.1.292 tightened `claude plugin test`. A failed `expect` inside a hook that the test registered, or a stub answer that the engine refuses, began to fail the test, where earlier versions let it pass silently.

Minimum version for the whole design: 2.1.293, because of `isDeferred`.